**Month-end close: tracing Claude charges through Google Cloud Marketplace**

An accountant closing the books for a company that uses Claude Models on Google Cloud (Anthropic managed) should start with the Google Cloud bill. This offering bills through Google Cloud Marketplace, and Anthropic doesn't send an invoice of its own.

**How usage becomes a charge.** Anthropic does the metering, then reports the usage to Google Cloud in Claude Consumption Units. One unit is $0.01 USD, which makes conversion simple:

| Claude Consumption Units | USD |
|---|---|
| 100 | $1.00 |
| 25,000 | $250.00 |
| 480,000 | $4,800.00 |

**Where to look up the data.** The **Usage** and **Cost** pages in the Claude Console show usage and cost. For automated reporting, query the Usage and Cost Analytics API (beta). Of the three predefined IAM roles, only `roles/claude.admin` allows the usage and cost calls.

**Commitments.** If the company holds a Google Cloud spend commitment, this usage counts toward it in the same way as any other Marketplace purchase.

**Charges past a limit.** A spend limit or a usage tier's monthly spend cap isn't a guaranteed ceiling on usage. Because the most recent usage may need a few hours before it counts, requests can keep going through for a while after the threshold is crossed, and those requests are billed. When comparing figures, also remember that the spend measured against a cap or limit uses list prices, with no discount applied.